**How to request a refresh token from an MCP client**

These steps follow Model Context Protocol (MCP) proposal SEP-2207, created 2026-02-04. They apply only to an MCP client that intends to use refresh tokens and is able to store them securely. The proposal records the design as accepted; confirm requirements against the current MCP specification and its changelog.

1. **Advertise support.** The client SHOULD list `refresh_token` among the `grant_types` in its client metadata. This tells the Authorization Server that the client supports refresh tokens.

2. **Read the Authorization Server metadata.** Look for `offline_access` in its `scopes_supported` field. This scope came from OpenID Connect (OIDC), but a match does not mean that the server implements OIDC, since any OAuth 2.1 Authorization Server can adopt the scope to let clients ask for refresh tokens explicitly.

3. **Augment the scopes if the condition holds.** When the client wants a refresh token and the scope is listed there, the client MAY add `offline_access` to the scopes it received from the resource server (the MCP server). The addition happens before the authorization request goes out. In plain Python, with no SDK involved:

```python
def scopes_to_request(resource_scopes, as_metadata, wants_refresh_token):
    scopes = list(resource_scopes)
    supported = as_metadata.get("scopes_supported", [])
    if wants_refresh_token and "offline_access" in supported:
        scopes.append("offline_access")
    return scopes
```

4. **Handle both outcomes.** A client MUST NOT treat step 1 or step 3 as a guarantee. The Authorization Server keeps discretion under its own policies and can decline to issue a refresh token, so the client needs a working path for the case where none arrives.

The three requirement levels differ: advertising the grant type is recommended, adding the scope is optional, and assuming success is prohibited.